`thinking_dropped` and `thinking_mismatch_allowed`, the two entry types in the Claude API's `input_transformations` field (beta header `thinking-binding-controls-2026-08-01`), differ in billing. A `thinking_dropped` block was removed by the preserved-thinking checks and is not billed, whether its `reason` is `prefix_binding_mismatch`, `model_binding_mismatch` or `organization_binding_mismatch`. A `thinking_mismatch_allowed` block failed the prefix check but went to the model unchanged, so it is billed.